**`mcp-server-SERVERNAME.log` files**

Files named `mcp-server-SERVERNAME.log` sit in Claude for Desktop's log directory (`~/Library/Logs/Claude` on macOS, `~/.config/Claude/logs/` on Linux). Each one contains the stderr (standard error) output of the Model Context Protocol (MCP) server whose name appears in the file name. The contents are not limited to errors. A stdio server, which exchanges JSON-RPC messages over standard streams and must never write logs to stdout, may send all of its logging to stderr, so routine messages show up in these files too.